**Office hours: "Can one request template serve both Claude Fable 5 and Claude Fable 5.2?"**

*The question.* A student's app lets users pick either model. Its Claude API template always sends `"tool_choice": {"type": "any"}` and has two features: one searches a recipe database, the other turns pasted text into a JSON shopping list through a tool that never executes.

*The answer.* The template as written works for only one of the two. Claude Fable 5 accepts forced tool use, and so does Claude Opus 5, since the refusal is decided model by model. Claude Fable 5.2 returns a 400, along with Claude Fable 5.1, Claude Mythos 5.1 and 5.2, Claude Opus 5.5 and 5.6, and Claude Sonnet 5.5 and 5.6.

Of the four `tool_choice` values, two force a call: `{"type": "any"}` demands at least one tool and `{"type": "tool", "name": "..."}` demands a specific one. The others are `{"type": "auto"}`, the default, where Claude chooses, and `{"type": "none"}`, which forbids tools. For Claude Fable 5.2 the student has to work with that second pair.

The two features need different repairs, because they forced a call for different reasons. The recipe search wants the tool to run, so it moves to `auto` with an instruction such as "Use the search_recipes tool to answer". An instruction is weaker than forcing: the app must inspect each response for a tool call and try again when there is none. The shopping list only wanted JSON, so structured outputs via `output_config.format` replace the tool altogether.